**Q: Metrics for a Claude legal pilot?**

The adoption roadmap in Anthropic's guide "Claude for the legal industry" names two criteria that together help assess whether a pilot is working. One is time saved, a common metric, tracked specifically as the team's cycle time on the pilot job before and after Claude. The other is how often a lawyer keeps Claude's draft without a meaningful rewrite. This measurement happens in Phase 2, the Pilot phase, when champions are running real workflows with real matter data. The roadmap has success measured against pre-defined criteria, so the team settles on them in advance.